# Decision guide: when a Claude application needs a tool function

Developers building on the Claude API can ask two questions about a planned feature to decide whether it calls for a tool function, which is a Python function that Claude can call while helping a user.

**Does the answer depend on real-time information?** If so, write a tool function that fetches it. A user who asks "What time is it?" needs the current time, and Claude would get it by calling the application's date/time tool.

**Does the request require an action?** If so, a tool function is again the mechanism, because tool functions also give Claude the ability to perform actions. Setting a reminder is one example.

The three tools built in the Claude Academy course "Building with the Claude API" show how needs map to functions:

| What the application needs | Tool to write |
|---|---|
| Today's date or the time right now | Get the current date and time |
| A date some length of time after another date | Add a duration to a date |
| A reminder for the user | Set a reminder |

**Once the decision is to write one,** three best practices apply to whichever tool is chosen:

- Use descriptive names, so that the purpose of the function and of each parameter is clear.
- Validate inputs, raising an error when a required parameter is empty or invalid.
- Provide meaningful error messages, since Claude can see them.

Plan for work beyond the function too. It has to be described to Claude in a JSON schema and then integrated into the chat system.